**I'm sketching a coding assistant on the Claude API and trying to decide what it should do. What kinds of jobs is the text editor tool meant for?**

The text editor tool (`str_replace_based_edit_tool`), Anthropic's tool for letting Claude view and modify files, has four typical uses. One is debugging, where Claude finds and fixes bugs ranging from syntax errors to faulty logic. Another is refactoring, with targeted edits that improve structure, readability and performance. Claude can also generate documentation, adding docstrings, comments or README files to a code base. Finally, it can write unit tests based on its analysis of the implementation. These are examples, and the tool works on text documents other than code as well.